**Decision guide: which sample prompt to adapt for a Claude Code task**

The appendix of Anthropic's guide "Scaling agentic coding across your organization" provides sample prompts for Claude Code that match three common situations.

**Something used to work and now fails.** Adapt the "content-rich prompt example", which debugs 500 errors on login. Paste the files involved, as it does with the login controller (where a comment flags line 45 as the point of failure), the database configuration, the current `.env` file and the `users` table schema. Say what changed recently. In the sample, the trouble started after `npm update`. List the fixes already attempted, which there include restarting the PostgreSQL service, verifying the database credentials, reinstalling `node_modules` and rolling back to a previous git commit. End with a direct request. The sample asks for the root cause and for a fix covering both the database connection issue and any potential problems in the authentication flow.

**The code works, has tests and needs improving.** Adapt Step 5 of the test-driven development example, which the guide titles "Refactor and enhance with Claude Code". Its prompt requests a security review of the authentication system, login rate limiting and enhanced error handling, and adds the condition "Maintain all existing test compatibility".

**Nothing has been built yet.** Adapt the "well-structured prompt example". It asks for a complete user management REST API with authentication, validation and comprehensive testing, and it organizes project requirements under labeled headings such as tech stack, functional requirements, expected API endpoints and data model requirements.